# The Zoom Video SDK Preflight Runbook: Purpose and First Checks

Anthropic's `knowledge-work-plugins` repository on GitHub includes a partner-built Zoom plugin, a Claude plugin for planning, building and debugging Zoom integrations. Among its files is `skills/video-sdk/RUNBOOK.md`, titled "Video SDK 5-Minute Preflight Runbook". It is meant to be used before deep debugging, and its stated aim is to catch the most common Video SDK failures fast. The runbook describes its own status modestly: the standard entrypoint for an agent skill is `SKILL.md`, so the runbook counts as a recommended operational convention and not as a required skill file.

The first check concerns the product itself. According to the runbook, the Video SDK serves custom video experiences and does not provide the Zoom Meeting UI. A developer who expects native Zoom meeting UI behavior should be using the Meeting SDK instead.

The second check concerns the lifecycle, meaning the sequence in which the client's calls are made. The required order is:

1. `createClient()`
2. `init()`
3. `join()`
4. `getMediaStream()`
5. `startAudio()` / `startVideo()`

The runbook attaches a warning to this sequence: stream APIs that are called before `join()` fail silently.

A later check looks at how the SDK is delivered to the app. The global name for the SDK differs between npm and CDN delivery, a difference that the runbook gives as `ZoomVideo` versus `WebVideoSDK.default`. It also tells developers with CDN or module setups to guard against SDK-load race conditions.